The `action` field of an Anthropic Compliance API `org_security_control_attestation_updated` activity determines `activity_id` and `type_uid` in the Open Cybersecurity Schema Framework (OCSF) 1.6.0 mapping. When the result is `99` (Other), also set `activity_name` to the `action` value.

| `action` | `activity_id` | `type_uid` |
| --- | --- | --- |
| `attested` | `1` (Create) | `300401` |
| `changed` | `3` (Update) | `300403` |
| `renewed` | `3` (Update) | `300403` |
| `cleared` | `4` (Delete) | `300404` |
| `lapsed` | `11` (Deactivate) | `300411` |
| Any other value | `99` (Other) | `300499` |